**Strong model for planning, cheap model for reading, same session?**

*Or does a Claude Managed Agents session lock everything to one model and one prompt?*

Mixing works. In a multiagent session of Claude Managed Agents (beta), every agent runs in its own thread: an event stream whose context is isolated from the others and which has its own conversation history. The model, system prompt, tools, MCP servers and skills in a thread come from the config of the agent that runs there. A coordinator on `claude-opus-5-6` can therefore delegate to a worker agent configured with Claude Haiku 5.5, a narrow system prompt and fewer tools. The two share the container and filesystem, while each keeps its own history.